**What `replayed: true` changes, and what it doesn't**

`replayed: true` on a stream delta in Resumable Messages (Claude Platform beta) affects the display only. If the app has already shown the output in that delta, it skips the delta when rendering, which stops the same output from appearing twice. Block assembly is unaffected by the flag: the content block is still built from every delta in the stream, and that includes the replayed ones.